# Local and Remote Transports in the Model Context Protocol

A transport in the Model Context Protocol (MCP) is the channel that carries messages between an MCP client and an MCP server. Two transports illustrate the main choice a developer faces: standard I/O and streamable HTTP.

The standard I/O transport works only when client and server run on one machine. That rules it out for a server meant to serve other people over a network.

Streamable HTTP removes the same-machine requirement. The client stays on the user's computer, the server runs on a remote host, and the two exchange JSON over HTTP connections in both directions. Because the server can live anywhere reachable over HTTP, this transport makes public MCP servers possible, open to anyone who wants to connect.

Remote hosting brings HTTP's own asymmetry with it. An HTTP server has a known URL, so a client can send it a request, such as a POST to `https://my-server.com/api`, and the server can answer without difficulty. The reverse direction is the problem. Clients have no known URL, so a server cannot easily start a request to one, and the client's reply back to the server becomes problematic as well. This is true of HTTP in general and is not peculiar to MCP, but it explains why several MCP features, which depend on the server reaching the client, are hard to build on plain HTTP.